Speeding up drafting so counsel has more time for judgment work is the role Anthropic describes for Claude across tasks such as regulatory monitoring and compliance updates, board materials and corporate governance, and review of marketing copy and product features. The same list covers outside counsel billing review and matter management, privacy impact assessments and data subject requests, non-disclosure agreement (NDA) triage with counterparty paper review, and contract review and redlining against playbook. These are the illustrative use cases for in-house legal departments in the guide "Claude for the legal industry."